**I keep our projects in ClickUp and a colleague mentioned a connector for Claude. What is it actually supposed to do?**

According to its listing in the Claude marketplace, the ClickUp connector "enables secure, real-time interaction between AI agents like Claude and your ClickUp workspace." The listing frames the purpose as AI-driven automation, which comes from connecting AI tools directly to ClickUp tasks, docs, Chat and more. Note the wording "AI agents like Claude" and "your favorite AI tools": the listing describes a link between AI agents and a ClickUp workspace, with Claude named as the example. The words "secure" and "real-time" are the listing's own claims about the connector.